A yoga studio owner has her reports delivered to Canva and asks for the same report each month. She wants to know whether the new one will alter last month's copy and how she will tell them apart.

Anthropic's small-business plugin has a fixed policy for its `canva` output preference: always a new design, never an edit of one that exists. Last month's Canva Doc stays as it was.

The skill also gives each new doc its own name so that runs never collide. It does this in three steps through the Canva connector:

1. It opens a transaction with `read-design`.
2. It applies one `update_title` operation in `edit-design`, setting a title made of the page title, the business and the date.
3. It commits the transaction.

The date in the title lets her separate one month's report from the next.